Sixteen tools appear on the Claude marketplace page for VistaPrint's custom printed products plugin. Grouped by the words in their names, three are searches: `search_assets`, `search_products` and `search_templates`. Three refer to documents: `create_document`, `edit_document` and `get_document`. Four more mention products: `configure_product`, `product_details`, `refine_product_selections` and `request_product_selection`. Two others mention assets: `upload_asset` and `remove_asset_background`. The remaining four VistaPrint tools are `add_to_cart`, `get_price`, `list_projects` and `render_preview`.